**Keeping plugins updated while the Claude Code auto-updater is off**

Someone who has switched off Claude Code's main auto-updater with `DISABLE_AUTOUPDATER` may still want installed plugins to update automatically. Claude Code allows that combination: plugin auto-updates can be forced despite the disabled main updater. The environment variable that does this is `FORCE_AUTOUPDATE_PLUGINS`, and the value to give it is `1`. On macOS, Linux or WSL, set it before launching:

```bash
export FORCE_AUTOUPDATE_PLUGINS=1
claude
```